**DEPRECATION WARNINGS and KNOWN ISSUES**

DEPRECATION WARNINGS and KNOWN ISSUES are two blocks in the sample changelog comment that the plugin-dev command-development skill gives for Claude Code slash commands. A deprecation warning names the version that deprecated a flag, the version that will remove it and the flag to use instead. Each known issue is listed by number with either a workaround or a planned fix. The sample, with illustrative values, reads:

```markdown
DEPRECATION WARNINGS:
  - The --legacy-mode flag is deprecated as of v2.1.0
  - Will be removed in v3.0.0 (estimated 2025-06-01)
  - Use --modern-mode instead

KNOWN ISSUES:
  - #123: Slow performance with large files (workaround: use --stream flag)
  - #456: Special characters in Windows (fix planned for v2.2.0)
```